A pilot of Claude for Microsoft 365 ends at noon on Friday, and the administrator, Brian, wants access to stop at noon. His plan was to switch it off the night before, to give signed-in users' apps time to notice.

The head start is not needed. Claude for Government release 2026.09.10.1 changed the "Claude Code" and "Claude for Microsoft 365" switches under Config > Product availability so that turning a product off takes effect at once for members already signed in to it. Previously, the change waited for the product to re-read its settings.

Brian can turn off the "Claude for Microsoft 365" switch at noon, after warning people that it applies immediately. A member who signs in to Claude for Microsoft 365 while it is off is told so on the sign-in page.